Diego, a site reliability engineer, is adding two questions to a Claude Code slash command. For the first, teammates may want logging and alerts together. For the second, the authentication method, only one answer makes sense.

The AskUserQuestion tool handles both through the `multiSelect` boolean on each question, as the plugin-dev plugin's command-development skill explains. Setting `multiSelect: true` lets the user select multiple options, in any combination of none, some or all. Setting `multiSelect: false` is for a single choice, and the skill says mutually exclusive choices should not use multi-select.

```markdown
Question: "Which features do you want to enable?"
Header: "Features"
multiSelect: true
Options:
  - Logging (Detailed operation logs)
  - Metrics (Performance monitoring)
  - Alerts (Error notifications)
  - Backups (Automatic backups)
```

```markdown
Question: "Which authentication method?"
multiSelect: false
```

Diego uses the first form for features and the second for authentication.